**Writing a switch statement over linked billing failures from `/v1/messages`. Will every failure have a code I can switch on?**

The `401` and `503` errors won't. In Claude Platform OAuth linked billing (beta), those two carry no error code, so match them on HTTP status plus `error.type`. Where a code exists, it's at `error.details.error_code`:

```json
{
  "type": "error",
  "error": {
    "type": "billing_error",
    "message": "...",
    "details": {
      "error_code": "linked_organization_spend_limit_reached"
    }
  }
}
```

Here `error.type` is the broad error type and `error_code` is the specific linked billing code. The request ID isn't shown in that body; read it from the `request-id` response header and log it with the message.